**Is there any reporting on Claude Design adoption, and can I pull it programmatically?**

Analytics > Claude Design, available on Claude Team and Enterprise plans, shows daily, weekly and monthly active users across the organization. It also has an active users chart of daily and weekly trends over 1 week, 1 month, 3 months or 1 year. The data is in UTC and refreshes daily. Claude Design must be enabled for your organization. Programmatic access depends on your plan: on Enterprise plans with the Analytics API enabled, Claude Design analytics are available through the Analytics API as well.